Out of the box, Claude leaves personal or sensitive subjects out of its memory: mentions of your health, religious beliefs, politics, race, ethnicity or gender identity aren't stored. People who would rather not re-explain such things can choose otherwise in two places. One is the notice that appears in chat, once only, the first time Claude turns down a memory for touching a sensitive area. The other is Settings > Your Claude, or Settings > Memory in the older layout, where the toggle is labeled "Include sensitive topics in memory".